**`data_residency.default_inference_geo`**

`default_inference_geo` is a read-only String in the `data_residency` block of the `anthropic_beta_workspace` data source, part of the Anthropic Terraform provider (`anthropics/anthropic`). It gives the inference geo that applies to a Workspace's requests when they omit the parameter. Its available values are "global" and "us".

```hcl
data "anthropic_beta_workspace" "example" {
  workspace_id = var.workspace_id
}

output "default_geo" {
  value = data.anthropic_beta_workspace.example.data_residency.default_inference_geo
}
```